A DevOps engineer wants to confirm that his Claude Code plugin mentioned a rollback somewhere in the middle of a long session. His model-judged check misses it, and a pattern for a quoted phrase fails as well.

With `claude plugin eval` (Claude Code v2.1.269 or later), setting a grader's `target` or `focus` to `trace` shows the session as JSON, one message per line. The two grader types see different amounts. A `regex` grader sees every message, while an `llm` judge sees only the first 12 and the last 12. A mid-session check therefore suits a regex:

```markdown
---
type: regex
pattern: rollback
flags: i
target: trace
---
```

Quotes and newlines inside the trace are JSON-escaped. The text `run "undo"` appears as `run \"undo\"`, so a regex must match `\"` rather than `"`.